A world history teacher is building a reading list on the Silk Road and is tempted to paste an AI's suggestions straight into his syllabus. The titles look plausible, but he has heard that such lists can include items nobody can find.

That risk is called hallucination, and Claude Academy's AI Fluency for K-12 Educators course lists its potential among the current limitations of generative AI. The course's "Testing the edges" exercise includes a quick check for it. Working on a topic he knows cold, the teacher opens a chat with Claude and asks for 2–3 specific resources for teaching it, such as a book, a video and a curriculum. He then spot-checks at least one of them with a simple question in mind: does it exist? He might look up the book in a library catalog and jot down what he finds.